Tomás has just inherited responsibility for his company's automated support setup, and he wonders whether connecting it to Claude would give him any tools related to the processes the AI agents follow. His company uses Lorikeet, a platform whose AI agents work across voice, chat and email, so he checks the Lorikeet plugin in the Claude marketplace on claude.com. Among the tools it lists, four have workflow in their names:

```
list_workflows
get_workflow
get_workflow_context
get_natural_language_workflow_guidelines
```

One name begins with `list_` and uses the plural, `list_workflows`. The other three begin with `get_`: `get_workflow`, `get_workflow_context` and `get_natural_language_workflow_guidelines`. The listing gives these tools by name only, so Tomás copies the four names exactly into his handover notes and then uses the "Add to Claude" link on the page to add the plugin.